When a question is about something visible on a Mac's screen, such as a set of numbers or a message that needs a reply, Claude can be shown it directly. Dragging captures a region, and hovering over a window sends an image of that window, once Turn on screenshots has been chosen on first use. For a file, drop it on the app icon or open it with Claude. Screen capture is a Mac feature of quick entry, the small overlay window in the Claude desktop app.